An office coordinator named Marcus asks Claude to log in to a catering portal and reorder lunches. The portal wants a one-time sign-in code and then shows a puzzle to prove that a human is present. Marcus has read about Claude finding such codes and about an option called **Let Claude try**, and he files a help desk ticket because neither seems to be there.

His company uses Claude Desktop on third-party (3P), where these two web features have specific limits. Claude can find sign-in codes only after the capability has been turned on, so the ticket's first request is for the administrator to turn it on. The second request can't be met: the **Let Claude try** option for CAPTCHAs isn't available in Claude Desktop on 3P.